**Finding the permissions of a role in the Claude Compliance API**

The permissions that belong to a particular role have their own path in the Claude Compliance API. A caller supplies the organization's identifier as `org_uuid` and the role's identifier as `role_id`, then sends a GET request to the `permissions` path beneath that role:

```
GET /v1/compliance/organizations/{org_uuid}/roles/{role_id}/permissions
```

In the Roles reference, the endpoint that answers this request is titled List Compliance Role Permissions.